**I put the original model back, so the session is in auto mode again, right?**

It isn't. Restoring a supported model does not bring auto mode back by itself in the Claude Agent SDK. After a switch to an unsupported model has moved the session from `auto` to `default` (a change that requires Claude Code v2.1.299 or later), the session remains in the `default` permission mode until you explicitly request auto mode.

With the supported model active, call `set_permission_mode("auto")` or `setPermissionMode("auto")`. If you skip that call, the session carries on in `default` mode, and tool calls that need approval and match no allow rule keep arriving at `canUseTool`, your application's approval callback.